**Q: Someone told me that just asking Claude for better fonts can lift the rest of a design too. Did Anthropic really see that?**

It did, though it phrased the spillover cautiously. In "Improving frontend design through Skills", published November 12, 2025, Anthropic compared output from a base prompt with output from the same prompt plus a typography section steering Claude toward more interesting fonts. It reported that typography alone leads to significant improvement, and that the mandate to use more interesting fonts "seems to encourage the model to improve other aspects of the design as well." Anthropic also noted that fonts are only one dimension, and went on to prompt for themes and for a combined set of design guidance.